# Code review: headers on a direct HTTP call to the Messages API

A pull request adds a hand-built call to the Claude API's Messages API, the endpoint that sends messages to Claude for conversational interactions. The service holds an access token. The submitted request line and headers were these, with the body omitted:

```http
POST https://api.anthropic.com/v1/messages
x-api-key: <access token>
```

**Comment 1: the token is in the wrong header.** `x-api-key` is a legacy fallback that accepts a Developer API key, and an access token does not belong there. Move it to `Authorization` in the form `Bearer <token>`. That header accepts an access token or a Developer API key, and it is required whenever `x-api-key` is not set.

**Comment 2: the version header is missing.** Every direct HTTP request that calls Claude must state the API version in `anthropic-version`, for example `2026-10-21`.

**Comment 3: the content type is missing.** `content-type` is also required, with the value `application/json`.

The corrected version:

```http
POST https://api.anthropic.com/v1/messages
Authorization: Bearer <token>
anthropic-version: 2026-10-21
content-type: application/json
```

**Comment 4: consider an official client SDK.** Anthropic's SDKs send the authentication, version and content-type headers for you, so none of these three headers would need writing by hand. They also bring built-in retry logic and error handling, which this code does not have yet.